**Scaling all cost estimates by one factor**

Showing every estimated cost at a fraction of the price, say 85%, takes a single number in Claude Desktop on 3P (third-party): 0.85. The factor applies to each estimate on the Usage page and must lie in the range 0 to 1. It goes in the managed-configuration key `inferenceModelPricingMultiplier` ("Price multiplier"), supported since version 1.37937.0. Nothing changes unless the estimate is turned on with `inferenceModelPricingEnabled`, because the multiplier is ignored otherwise.